Dropped events are the outcome when a Claude Managed Agents webhook delivery fails on its last attempt (an event gets up to three per endpoint). The event is not placed in a queue for later, and nothing signals that it was lost. For this reason webhooks cannot serve as a durable log of state changes. Applications that must observe every transition should reconcile, which means listing or fetching the resource and comparing it with their own records.